Label previews on a print shop's ordering site take several seconds to render. The agent that places orders kept capturing half-drawn pages, so its developer added a fixed delay after every single action.

Claude can request a pause only where one is needed. The browser use tool (`browser_toolset_20260801`) includes a `wait` member that pauses for `duration` seconds:

```json
{ "duration": 8 }
```

The allowed range is 0 to 30 seconds, identical to the range of `hold_key`, the member that keeps a key pressed. The API tells Claude about this bound but doesn't enforce it. The executor, which is the developer's code that runs each call against the browser, should therefore validate `duration` before sleeping. After the pause it returns a short `text` acknowledgment and may attach a screenshot as an `image` block.